Before building anything larger, a physics student wants the smallest possible Python script that asks Claude Code a question and shows what comes back. The function for this in the Claude Agent SDK for Python (Python 3.10 or later) is `query()`, an async function for querying Claude Code.

`query()` does not hand back a single string. It returns an `AsyncIterator` of response messages, so the student reads them with `async for`. That loop belongs inside an async function, which `anyio.run(main)` starts:

```python
import anyio
from claude_agent_sdk import query

async def main():
    async for message in query(prompt="What is 2 + 2?"):
        print(message)

anyio.run(main)
```

The question goes in the `prompt` argument, and each pass through the loop prints one response message.